When someone wants to know what needs fixing across their incident.io plugins, skills and connections, which together form the incident.io agent estate, a health review can tell them. The review names what to fix and stops there, "without fixing anything itself." In the incident.io plugin for Claude, the skill that performs this review is `doctor`.